**Threshold and timing of MCP log notifications**

Suppose a Model Context Protocol (MCP) client requests the level `error` for one request. The server may then deliver messages rated `error`, `critical`, `alert` or `emergency`, since those are at or above the threshold. Sending them is optional, and any that are sent appear as `notifications/message` on that request's response stream ahead of the final response. The threshold is the value of `io.modelcontextprotocol/logLevel` in the request's `_meta`:

```json
"_meta": {"io.modelcontextprotocol/logLevel": "error"}
```

Protocol version `2026-07-28` defines this behavior and also deprecates the Logging feature.